An editor at a security newsletter is fact-checking a sentence about how widely Anthropic broadened its effort in which Claude is used to find software vulnerabilities. The draft says only "many companies," and she wants numbers and a date.

The effort is Project Glasswing. In an article dated June 2, 2026, titled "Expanding Project Glasswing," Anthropic announced that it was extending the project to approximately 150 new organizations in more than fifteen countries. Her correction should keep both qualifiers: the organization count is approximate, and fifteen is a number the country count exceeds. The 150 are also new organizations, so the figure describes the expansion and is not a total. The announcement followed "Project Glasswing: An initial update," dated May 22, 2026.